On Claude Platform on AWS, the beta Delete Session Resource endpoint for Managed Agents is reached at a regional host, `aws-external-anthropic.$AWS_REGION.api.aws`. The curl example signs the request with AWS SigV4 using AWS access keys, and adds a session token and a workspace ID as headers:

```bash
curl https://aws-external-anthropic.$AWS_REGION.api.aws/v1/sessions/$SESSION_ID/resources/$RESOURCE_ID \
    -X DELETE \
    -H 'anthropic-version: 2026-10-21' \
    -H 'anthropic-beta: managed-agents-2026-04-01' \
    --aws-sigv4 "aws:amz:$AWS_REGION:aws-external-anthropic" \
    --user "$AWS_ACCESS_KEY_ID:$AWS_SECRET_ACCESS_KEY" \
    -H "x-amz-security-token: $AWS_SESSION_TOKEN" \
    -H "anthropic-workspace-id: $ANTHROPIC_AWS_WORKSPACE_ID"
```